**The viewport as the single frame**

The viewport is the only coordinate frame in Claude's browser use tool (`browser_toolset_20260801`). Its origin is the top left of the rendered page, and no desktop or window frame surrounds it. Since the toolset declares no display dimensions, a model such as `claude-opus-5-5` infers the viewport size from returned screenshots, which should therefore share one consistent size. `zoom` leaves the frame unchanged: its `region`, and any coordinates emitted after the zoomed image arrives, are still full-viewport pixels.